Gabriel already sends Claude Code work to the background with `--bg`, which starts a background agent and returns immediately. He has two new needs: running a plain shell command in the background without Claude, and handing a review to one particular subagent he has set up.

Both are combinations with `--bg`. Adding `--exec` runs a shell command as a background job instead of starting a Claude session. Adding `--agent` runs a specific subagent in the background:

```bash
claude --bg --agent my-custom-agent "review the latest changes"
```

So `--exec` fits his shell command, and `--agent` fits the review. The general rules for `--bg` still hold: Claude Code checks workspace trust for the directory first, and the flag can't be used with `-p` or `--print`.